The logs of a flight-school scheduling assistant show something odd. On `claude-opus-5-6`, one response asked for the school's own aircraft-availability function and also for an airport notices page, yet it came back with no page content. The developer suspects a failed download and starts writing retry logic.

No retry is needed. The page reading comes from the web fetch tool on the Claude API, and the availability function is a client tool, which the application runs. When Claude places both in one group of parallel tool calls, the API returns early with `stop_reason: "tool_use"`, before the fetch has run.

The application should run the availability function and send back its `tool_result` block. The API performs the pending fetch at that point. Web fetch itself never needs a `tool_result`, because the API executes it.